`max_tokens` on the Claude API counts the thinking that the current request generates. That thinking also occupies the context window and is billed as output. Older thinking is excluded from `max_tokens`. This covers thinking from earlier requests in the turn in progress, and thinking from earlier turns on a model that keeps it, such as Claude Opus 5.5. Both older kinds still take room in the context window, and both are billed as input.